Before letting a new review agent act on live code, Oskar wants evidence that it catches what his engineers catch. Anthropic's article "The path to an AI-native SDLC" recommends running a new agent in shadow mode first. Grade it on the team's eval set, the test cases that define correct results. Let it assess live changes without taking action. Then compare its output with the team's decisions.

Testing moves through three stages. By hand, a person prompts each step until the agent catches the team's past bugs. In shadow, Claude reviews without acting until it misses nothing serious that reviewers catch. Automated, Claude reviews before a person approves, and the team pauses if reverts rise. Oskar should also run the eval set again whenever a rule, a skill or the model changes.